**Which field should a Claude Code PreToolUse hook inspect for a lookup?**

Claude Code has four tools that find information: `Glob`, `Grep`, `WebSearch`, and `WebFetch`. A PreToolUse hook receives each call's arguments in `tool_input`. Start from the question that the hook must answer.

**What is Claude looking for?** In `Glob`, `pattern` is a file-matching glob like `"**/*.ts"`. In `Grep`, `pattern` is a regular expression run against file contents. `WebSearch` puts its search terms in `query`, and `WebFetch` pairs a `url` with a `prompt` to run on whatever it retrieves.

**Where on disk does it look?** Check `path`, which both local tools treat as optional. `Glob` accepts a directory and falls back to the current working directory. `Grep` accepts a directory or a single file, and its optional `glob` field, such as `"*.ts"`, filters the files further.

**Which sites are in scope?** A `WebSearch` call may include `allowed_domains`, so that results come only from those domains, or `blocked_domains`, so that those domains are excluded. Both are optional arrays.

**How thorough is the web search?** Read `mode`, which requires Claude Code v2.1.282 or later. `"extended"` asks for the full search and `"standard"` for a lighter one. Treat a missing value as a full search, because some sessions never send the field.

**How does a content search match and report?** `Grep` has the booleans `-i` for ignoring case and `multiline` for multiline matching. Its `output_mode` is `"files_with_matches"` unless set to `"content"` or `"count"`.

**Is Claude continuing through a long page?** On Claude Code v2.1.290 or later, look for the optional `offset` in `WebFetch`, a count of characters skipped from the top of the page.